**Staying on an older Claude model is the thrifty choice, surely? Why would a cost audit list it as a finding?**

Because moving up is one of the cost levers. If the model in your request code is one or two generations behind the current model in its tier, a Claude API cost profile should record that. Spend is judged per completed task rather than per token, and a model that finishes in fewer turns can cost less overall. The profile should also ask whether the model and the `effort` setting were ever swept against an eval, meaning tried at different values and scored on your own tasks. Model choice and effort are tradeoffs that change what the model can do, so validate a switch before keeping it.